More than 300 custom Claude skills hold one engineering team's operational playbook, covering tasks from creating new detectors to managing infrastructure and reviewing code. Claude Code is a core part of the development workflow for 100% of that team's engineers, and tools built for internal use turn into product features. Anthropic's case study describes this flywheel between engineering velocity and product capability at the cybersecurity startup Artemis.